**How long Claude Code caches exported AWS credentials**

One hour is the cache duration when a credential export command for Claude Code on Amazon Bedrock gives no expiry time. The command can tie caching to the real lifetime of the credentials by returning a valid ISO 8601 timestamp, and Claude Code then holds them until five minutes ahead of that moment. The command in question is the one set in `awsCredentialExport`, and the timestamp goes in the optional `Expiration` key of its JSON output.